**Questions teams ask before their first eval of Claude models**

*Why run an eval when the engineers already have views on the best model?*
Views differ from one engineer to the next. An eval is a test that models take, and it answers the question of which Claude model handles a task best with a number.

*What does an eval consist of?*
It needs realistic inputs, an expected answer for each input, and a way to grade what each model returns.

*Does it have to be large?*
No. A useful eval can start small. Claude Academy's Introduction to Evals course calls 20 to 50 simple cases a great start, where a case is one input with its expected answer.

*Human review gives the best quality, so why not have people grade everything?*
A person reading each answer does produce the best grading, but it is slow and costly. It therefore ranks last, after code-based grading and an LLM judge, which is a second model that checks answers. The same set gets run again and again, so the everyday grading has to work without a person.

*Are a few carefully reviewed cases worth more than many automated ones?*
For the same effort, they are worth less. Many cases graded automatically tell you more than a few graded carefully by hand, so favor volume over polish.

*When are people still the right graders?*
People should grade specialized, high-stakes work and answers that come down to judgment. A person also hand-grades a sample of answers before an LLM judge is trusted.